**Q: We have no call transcripts and no win/loss numbers. I gather some message pillar fields in the Brand Voice template depend on that data. True?**

That's right. In the guideline template of Tribe AI's Brand Voice plugin for Claude Cowork, each key message pillar (a named theme within the Messaging Framework) lists three fields with no condition attached: a one-sentence core idea, the contexts for when to use it, and example phrasing as a quote. Two more are conditional. "Frequency in conversations" is given as a percentage only if transcript data is available. "Effectiveness", rated High, Medium or Low, is given only if outcome data is available. Without either kind of data, your pillars would show the idea, the contexts and the phrasing.